**How to prepare for intake with the /written-consent skill**

The corporate-legal plugin in Anthropic's claude-for-legal repository includes `/written-consent`, a skill that drafts unanimous written consents, by which a board or committee approves an action without meeting. Step 1 identifies the action, and the skill has Claude gather five answers.

1. **State what is being approved.** One sentence is what the skill asks for.
2. **Bring the supporting detail.** For an officer appointment, that means the officer's name. For an equity grant, it means the grant amount and price. For a contract approval, it means the counterparty and contract value.
3. **Give the effective date.** It is either today or a specific date.
4. **Name the signatories.** They are the full board or a specific committee. At this point the skill has Claude consult the written-consent scope in the practice profile, `~/.claude/plugins/config/claude-for-legal/corporate-legal/CLAUDE.md`. If that scope says certain actions require a meeting rather than a consent, Claude is to flag it immediately.
5. **Report any director conflict.** The question is whether any director has a material interest in the action. If one does, Claude is to flag it. According to the skill, the conflicted director may still be able to sign, depending on state law and the nature of the conflict, but the consent should disclose the conflict and you should confirm.

With these answers gathered, the skill classifies the action before any precedent search begins. It uses one of two labels: "Routine — direct precedent likely" or "Review flag — major one-off, outside counsel prudent."